After fetching a ready-made instruction from his newsroom's MCP (Model Context Protocol) server, Daniel assumes he still has to assemble a conversation around it. He has started sketching Python code to decide which parts are user turns and which are assistant turns before anything goes to Claude.

That assembly step is unnecessary. An MCP prompt is already a set of user and assistant messages, and a client's `get_prompt` method returns those messages:

```python
async def get_prompt(self, prompt_name, args: dict[str, str]):
    result = await self.session().get_prompt(prompt_name, args)
    return result.messages
```

The value in `result.messages` forms a conversation that is ready to be fed directly into Claude. Daniel's client retrieves the prompt with its arguments interpolated and sends the complete prompt on to Claude, with no need to compose the turns itself.